`spawn-runner` is the hook that the Claude Code self-hosted runner orchestrator executes, as `${hooks-dir}/spawn-runner`, once for each spawn request. It belongs to on-demand runners in self-hosted environments, which are in public beta on Team and Enterprise plans. The hook must submit its workload asynchronously and must not wait for the new runner to boot. It also has a deadline: it has to return within `--hook-timeout`, which is 60 seconds by default.